Kenji delivers Claude Desktop settings from a bootstrap server, the server whose address is in `bootstrapUrl`. He added the company's Amazon Bedrock proxy, which runs on a different host, to the delivered configuration. The laptops behave as if the proxy address was never sent.

The cause is origin pinning in Claude Desktop on 3P, the third-party inference deployment. The key `inferenceBedrockBaseUrl` is origin-pinned: when a bootstrap server delivers the URL, it must share the origin of `bootstrapUrl`, or Claude Desktop drops it.

Kenji has three ways forward:

- He can serve the proxy from the same origin as `bootstrapUrl`.
- He can set `bootstrapOidc`, which lifts the limit.
- He can set `inferenceBedrockBaseUrl` in an MDM profile, the local configuration file or the Enterprise Admin Console, where the limit does not apply.

A bootstrap-delivered value of this key is also consent-required.